A grant writer keeps a list of jobs he might give an AI model: outlining a proposal, summarizing his nonprofit's results, checking this year's funder deadlines. He keeps discovering mid-task that the model lacks something essential.

An exercise in Claude Academy's AI Capabilities and Limitations course adds an annotation that catches this early. For each task on the list, flag whether you can lean on the model's knowledge or need to bring the knowledge yourself through context, documents or search. The flag matters because a model's knowledge comes from training data, stops at a cutoff date, and is thin on niche, local and recent topics.

He marks proposal outlining as "lean on the model." Summarizing results gets "bring documents," since they are internal. Funder deadlines get "use search," since they changed this year.